# Questions and Answers: How Kepler Approaches Trust and Verification

Kepler is the startup behind Kepler Finance, a research platform for financial services that uses Claude for reasoning and interpretation. These answers draw on Anthropic's article about Kepler dated April 30, 2026.

**Why did Kepler build compliance features at the start?**
Financial institutions require compliance infrastructure before they will engage. For that reason, full audit logging, siloed customer environments and end-to-end provenance were part of Kepler's platform from the beginning.

**Which certifications did Kepler have?**
As of April 30, 2026, the company had SOC 2 Type II certification, with ISO 27001 certification underway.

**What is provenance, and when should it be built?**
In Kepler Finance, provenance means that an analyst can trace each number back to its exact line item in the original document. The Kepler team's best practice is named "Build for provenance from day one." Their argument is that professionals are trained to verify everything, so provenance must shape the whole system instead of being attached at the end.

**How does the Kepler team recommend catching errors in Claude's output?**
Their practice "Invest in evaluation before prompts" calls for automated pipelines that test the output against known-correct answers at every stage. Each stage is tested on its own, and the full pipeline is also tested end-to-end.

**Why put evaluation ahead of prompt work?**
The team points to the cost of a regression that goes unnoticed. In finance, they say, a silent regression is how a client is lost permanently.